Hiro's weekly readout for a subscription app has swollen to a dozen graphs, and people stop reading before they reach the point. He wants Claude's version to be tighter than his own.

A chart limit in the prompt does this. When Hiro asks Claude Cowork for a metrics narrative, he ends the request with:

```
write the "what happened and why" narrative with the two charts that prove it.
```

Asking for "two charts that prove it" keeps Claude's output to the pair that carries the argument, instead of a dashboard dump. One is the before/after, showing that the metric moved. The other is the segment split, showing which group of users explains the move. Claude writes those chart images, along with the narrative, back to the working folder that Hiro pointed it at.